**How can I tell that my Claude Desktop on 3P rollout actually took effect?**

Generate a diagnostic report on any configured device. Open Claude Desktop, choose **Help → Troubleshooting → Generate Diagnostic Report**, and click **Export to file**. Three files in the saved `.zip` describe the state of your third-party (3P) deployment:

- `managed-config.txt` shows where the app read the configuration from and each key's configured or default value. Secret values are redacted, and anything that the app couldn't parse is listed under `Parse errors`.
- `provider-status.txt` tells you whether the provider settings are complete and valid.
- `deployment-mode.txt` tells you whether the app is running in third-party mode.